**Token counting for a conversation on a thread**

Token counting isn't supported by message threads, the Claude Messages API beta (header `message-threads-2026-08-12`) in which continue requests carry only new messages. To get a count for a threaded conversation, count the full conversation from your own copy and include its `system` and `tools`. Continue requests leave those two fields out, so take them from what the create request sent.